Plant managers at a seafood processor want November 2026 Claude costs listed under readable titles. The developer has Python SDK rows from a Usage and Cost Analytics API report grouped by project (beta, for Claude Enterprise organizations with access to project tags), and each row carries only an ID.

The missing piece is a lookup against the Claude Enterprise Analytics API: Get Chat Project Usage for `claude_proj_` IDs, Get Project Usage for `chan_` IDs. Both requests send `starting_date=2026-11-01` and `ending_date=2026-12-01`; the end date is exclusive. With `projects` holding the entries gathered from every page and `rows` holding the cost rows, the join is short:

```python
names = {p["project_id"]: p.get("project_name") for p in projects}

for row in rows:
    project = row.group.claude_project_id
    print(names.get(project) or project, row.cost.amount)
```

The `or project` fallback matters because either endpoint can leave `project_name` missing for a project.